**Q: I haven't hooked up QuickBooks, Stripe, or anything else yet. That means the report-builder skill in Anthropic's Small Business plugin is useless to me until I do, right?**

A: No. The skill treats having no connectors at all as a supported path, not a failure. It has Claude ask you for a CSV or XLSX export, read the file, and build the identical report from it. The skill suggests saying so plainly, in words like these: "I don't see a connected data source. Export the sales report from your system and drop it here — I'll build the same report from that." It notes that owners with tool sprawl live in this mode, and it says the report is just as good.